# Decision Guide: Claude Code Variables for Working in an IDE

Claude Code connects to an editor through its IDE extension. Three environment variables change how the extension is installed and reached, and a fourth changes what the startup logo shows.

**You don't want Claude Code to install the extension.** Set `CLAUDE_CODE_IDE_SKIP_AUTO_INSTALL` to `1`, and the `/ide` command no longer installs it. Setting `autoInstallIdeExtension` to `false` is equivalent, so either one is enough. Versions before v2.1.318 have a second trigger: they install or update the extension whenever `claude` starts in a VS Code, Cursor or Devin Desktop terminal. The variable blocks that trigger as well.

**The IDE is running, but auto-connect doesn't find it.** Set `CLAUDE_CODE_IDE_SKIP_VALID_CHECK` to `1`. Claude Code then skips validating the IDE lockfile entries while it connects.

**The connection has to use a particular host address.** Put that address in `CLAUDE_CODE_IDE_HOST_OVERRIDE`. Without it, Claude Code detects the correct address automatically, including the route from WSL to Windows, so running under WSL isn't in itself a reason to set it.

**You are about to share or record your screen.** The startup logo displays the working directory, and that path can reveal your OS username. Setting `CLAUDE_CODE_HIDE_CWD` to `1` hides the directory in the logo.

For a single terminal session on macOS, Linux or WSL, export the variable you chose before launching:

```bash
export CLAUDE_CODE_IDE_SKIP_VALID_CHECK="1"
claude
```